**Reviewing a plan from Claude Code's plan mode**

Plan mode in Claude Code, in which Claude researches the code without editing source files, ends with a plan that you should actually read rather than skim. The more thorough that plan is, the fewer surprises appear once Claude starts executing. If a step is wrong or something is missing, ask Claude to add it where you want it. Iterating on the plan is much faster than letting Claude run, hoping for the best, and cleaning up the mess.